**The `Mcp-Name` header**

`Mcp-Name` is one of the standard headers in SEP-2243, a Model Context Protocol (MCP) proposal created on 2026-02-04 for the Streamable HTTP transport. It mirrors either `params.name` or `params.uri` from the JSON-RPC body. Three kinds of POST request must carry it: `tools/call`, `resources/read` and `prompts/get`. For a call to a tool named `get_weather`, the header reads:

```http
Mcp-Name: get_weather
```

Changes made after the proposal became Final appear in the current MCP specification.